**Q: Can a user get around a read-only workspace folder on an SSH host by switching to bypass permissions mode? And can I carve out one writable subfolder?**

For Claude's file tools, the answer to both is no. When an `allowedWorkspaceFolders` entry has `mode` set to `ro` and its rules apply (Claude Desktop 2.31226.0 or later, with Claude Code on a Linux or macOS host), those tools refuse to create or change a file under the path, even in bypass permissions mode. A writable entry nested inside a read-only entry is read-only for them too. These checks aren't a lock on the folder: the SSH user and other programs under that account can still write unless the host's file permissions stop them.